**ToolUniverse plugin for Claude: its connector is hosted remotely, so nothing runs on my machine, correct?**

No, the connector runs locally. In the Claude marketplace on claude.com, the ToolUniverse plugin's listing has a "What's included" area that shows what comes with the plugin. The entry there is a connector, and it is marked "Runs on your computer." So if you use ToolUniverse, expect the connector it includes to run on your own machine. The same entry also carries the label "Github.com." ToolUniverse is the plugin whose listing bears the tagline "Democratizing AI scientists with ToolUniverse."